**Handling an unknown key ID in a Claude Tag token**

A token whose key ID your Claude Tag gateway doesn't recognize should trigger a fresh download of the signing keys before any rejection. The gateway, which you operate in front of your internal systems, gets those keys from the JSON Web Key Set at `https://identity.anthropic.com/agents/jwks.json` and should allow no algorithm other than ES256. A standard JWT or OpenID Connect library handles verification, and the discovery document lives at `https://identity.anthropic.com/agents/.well-known/openid-configuration`. The issuer value to match, exactly, is `https://identity.anthropic.com/agents`.